**Q: "Data breach" has the word data in it, so Anthropic's ticket-triage skill files it under Data, yes?**

No, "data breach" is listed as a signal word for Security. In the taxonomy of the ticket-triage skill, part of Anthropic's customer-support plugin, Security covers security concerns, data access or compliance questions, and its other signal words include unauthorized, GDPR, SOC 2 and vulnerability. The Data category is for data quality, migration and import/export issues, indicated by terms such as missing data, incorrect data and duplicates. A third category, Performance, handles speed, reliability or availability issues, with signal words that include slow, timeout, latency, down and degraded.